**Explaining Anthropic traffic from a fully restricted Claude Desktop on 3P app**

Requests to `api.anthropic.com` at launch and then every 10 minutes, the default interval, are configuration downloads. A connection to `claude.ai` appears at user sign-in. On version 20.10192.0 or later, requests to `downloads.claude.ai` can be for the model catalog. When Claude Desktop on third-party (3P) shows this traffic although all the keys that turn off Anthropic connections are set, it matches an app that receives its configuration from the Enterprise Admin Console, where those connections remain.